**I already sent a test request through each new workspace. Isn't that the ZDR access check too?**

Those are two separate tests in the zero data retention (ZDR) setup for end customers.

The routing test, on the Claude API, shows that requests land where you intend. Send one request through each workspace and compare the `anthropic-workspace-id` response header with that workspace's ID. Until ZDR access is on, use a model that doesn't require data retention.

The access test shows whether ZDR access is on. Send one request through the workspace for eligible end customers only, to a model that your terms cover. It applies on the Claude API, Claude Platform on AWS, and Claude Models on Google Cloud (Anthropic managed). Run it before you move eligible traffic.